**`inference_data_privacy` in Create Workspace**

`inference_data_privacy` is an optional object in the Claude API's beta Create Workspace endpoint (`POST /v1/organizations/workspaces`). It controls where the Workspace's retained inference data and transcript copies go, and whether Anthropic's human review applies. Its sub-fields are `human_review`, `safeguards_storage` and `transcripts_storage`. Using it requires `efs-2026-10-01` in the `anthropic-beta` header. The object can't be null, and neither can any of the three sub-fields.

```
POST /v1/organizations/workspaces
anthropic-beta: efs-2026-10-01

{"name": "Production", "inference_data_privacy": {"human_review": {"type": "enabled"}}}
```